Claude Opus 5 has a context window of 1M tokens. The context window is the amount of text, measured in tokens, that the model can work with at once. On Opus 5 the 1M figure is both the default and the maximum, so the window starts at its largest size. The model's output is capped separately, at 128K max output tokens.